**Context exhaustion and how context editing addresses it**

An agent that works through tool calls accumulates tool results as it executes its task, and those results take up room in its context window. Anthropic observed in September 2025 that production agents handling complex tasks, and generating many tool results, often exhaust their effective context windows. A developer in that position had to choose between cutting agent transcripts and degrading performance. This was Anthropic's stated reason for bringing context management, meaning context editing and the memory tool, to the Claude Developer Platform on September 29, 2025.

Context editing works on the contents of the window itself. When token limits are approaching, it automatically clears stale tool calls and their results, and it leaves the flow of the conversation intact. Anthropic described two effects. The agent can run for longer before anyone has to intervene manually, and effective model performance increases because Claude is focusing only on relevant context.

The model contributes too. Anthropic said that Claude Sonnet 4.5 has built-in context awareness, which means that it tracks available tokens throughout a conversation in order to manage context more effectively. According to Anthropic, this enhances context editing as well as the memory tool, the companion feature that stores information in files outside the window.

Anthropic supported the feature with a result from a 100-turn web search evaluation, reported in the same announcement. With context editing, agents completed workflows that would otherwise have failed because of context exhaustion. Token consumption also fell by 84%.